**Rotating a signing key without dropped exchanges**

A clean rotation has an overlap on both ends. The incoming key goes into the identity provider's published key set 15 minutes or more ahead of its first signature, and the outgoing key stays until every token it signed has expired. Signing with a new key immediately risks as much as 1 minute of signature errors in Claude Platform's Workload Identity Federation. The cause is Anthropic's JWKS cache, which exists for issuers in `discovery` and `explicit_url` modes.